**Q: So I catch Claude's `TaskCreate` call in my Python Agent SDK app and try to file the task under its ID, but there's no ID in `block.input`. Am I reading the wrong key?**

No key will work, because the assigned task ID isn't part of the `TaskCreate` input. It arrives later with the tool's result. Park the call's details in a `pending_creates` dict keyed by the `ToolUseBlock`'s `block.id`, then pop them when the `ToolResultBlock` with a matching `tool_use_id` shows up:

```python
# On the TaskCreate ToolUseBlock
self.pending_creates[block.id] = {
    "subject": block.input.get("subject", ""),
    "activeForm": block.input.get("activeForm") or block.input.get("active_form"),
}

# On the ToolResultBlock
create = self.pending_creates.pop(block.tool_use_id, None)
```

`block.id` identifies the tool call, not the task. Once the pair is matched, read the task's real ID from the `tool_use_result` field of the `UserMessage` carrying that result.